**A cache miss compared with invalid thinking**

Developers who know prompt caching have a useful starting analogy for returned thinking blocks on Claude Platform. Changing earlier content under prompt caching results in a cache miss. On a model with preserved thinking, such as Claude Fable 5.2, changing earlier content does more: the thinking that follows the change becomes invalid, since its reasoning addressed precisely the `system`, `tools`, and messages that preceded it. The mechanism that detects this is the prefix check.